Cleaning up leftover beta headers in a Claude API client changes more than the request. The Files API and the Skills API have both left beta, yet calls that still carry their former headers succeed and are answered in the old beta response shapes. Code that parses those responses is therefore reading the beta format as long as the headers stay. The values to look for are `files-api-2025-04-14` for files and `skills-2025-10-02` for skills; neither is needed anymore.